**Q: I assumed SEP-2567 only made `Mcp-Session-Id` optional. Do sessions stick around for servers that want them?**

They do not. SEP-2567, "Sessionless MCP via Explicit State Handles" (status Final, created 2026-03-11), removes the session concept from the Model Context Protocol altogether. The `Mcp-Session-Id` header is removed, and the spec language describing session lifecycle and session-scoped behavior is deleted. The result is a protocol that is sessionless at every layer. A server that needs state across tool calls returns an identifier from a creation tool and accepts it on later calls.

As a Final proposal, SEP-2567 is a historical record of the design as accepted and does not reflect later protocol changes, so the current MCP specification and its changelog hold the authoritative requirements.